An accountant reviewing a month-end packet needs to know how the register behind it was built. With Xero it is assembled from documents and bank lines rather than exported as a single report, and the packet has to say so. The month-end-prep skill in Anthropic's Small Business plugin handles this by having Claude write "Xero (ledger: bills, invoices, and bank transactions for the month)" on the packet's "Reconciled" line.